# True or false: Claude Fable 5.2 and Claude Mythos 5.2

**1. Sending a thinking block from an unrelated account makes the request fail.**
False. Thinking blocks from Claude Fable 5.2 and Claude Mythos 5.2 work only in the producing account or one linked to it, but a block sent by any other account causes no error. The API drops it before the model receives it, and the request succeeds.

**2. A Claude Fable 5.2 refusal that arrives before any output is always free.**
False. Billing for such a refusal depends on its refusal category.

**3. An unbilled refusal still uses up rate limit.**
True. The refusal counts against rate limits whether or not it is billed. Fallback credit is a separate mechanism that refunds the prompt-cache cost of switching models.

**4. Any Claude API customer can call `claude-mythos-5-2`.**
False. Claude Mythos 5.2 is limited to organizations verified through Anthropic's verification programs, for example the Cyber Verification Program. An organization requests access by applying to the program covering its use case or by contacting its account team.

**5. Batch processing halves the standard input and output rates, and fast mode doubles them.**
True for Claude Fable 5.2 and Claude Mythos 5.2. Standard rates are $8 input and $40 output per million tokens (USD). Batch processing costs $4 and $20. Fast mode costs $16 and $80.

**6. Claude Fable 5.2 treats style rules as loose suggestions.**
False. It follows them closely, to the point that a hard cap on sentence length can make its prose choppy.